The `details` object inside a Claude API error can carry an `error_code` that narrows a broad error `type` to one cause. Only some errors have it. On the Messages API, a 429 `rate_limit_error` caused by the monthly spend cap looks like this:

```json
{
  "type": "error",
  "error": {
    "type": "rate_limit_error",
    "message": "You have reached your API usage limits: ...",
    "details": { "error_code": "enforced_spend_limit_reached" }
  },
  "request_id": "req_018EeWyXxfu5pfWkrYcMdjWG"
}
```

Hitting a rate limit yields the same status and `type`. Other APIs that return the spend-cap 429, such as Claude Managed Agents, leave the code out.